# Sentry credentials in the Managed Agents triage quickstart, compared

Setting up the Sentry triage quickstart for Claude Managed Agents (`managed-agents/sentry` in anthropics/claude-quickstarts) involves two separate OAuth grants. The quickstart's CLAUDE.md tells Claude to explain both before the second browser window opens.

| | Claude Code plugin credential | Vault grant |
|---|---|---|
| Serves | The interactive conversation | Unattended runs |
| Obtained by | Running `/mcp` and signing in, if the plugin's `sentry` MCP server is not authenticated | `oauth_setup.py`, which saves it to the vault |
| Used for | Listing the organizations and projects that the user can access | The agent's connection to `https://mcp.sentry.dev/mcp` |

With the first credential, Claude uses the installed Sentry plugin to show the available organizations and projects, and the user picks the target; Claude must never guess it. The second is a refreshable `mcp_oauth` credential kept in a vault, the Managed Agents resource for credentials, so the session's sandbox never holds a token.

The two are kept apart by rule. Claude is never to inspect or copy Claude Code's credential storage, and never to put a Sentry token in `.env`, in a shell variable or in the agent prompt.

A third kind of token does not fit this design. Some Sentry organizations reject the user-bound MCP OAuth token. The org-issued token that would work there needs the header `Authorization: Sentry-Bearer`, while the vault can only send `Bearer`. In that case CLAUDE.md tells Claude not to loop on re-authorizing, and to show the user the README's "Known limitations" and the `sentry-cli` alternative that it points to.